"Asking for a system prompt change" is the part of CONTRIBUTING-skills.md, a template in Anthropic's single-agent-loop-kit repository, that describes how a contributing team requests an edit to a shared agent's system prompt. The request has to be opened with the failing eval task that motivates it. The central agent team, which owns the prompt, will first attempt a fix through a skill, a tool result or a deletion. In the template's words, "New sentences in the system prompt are the last resort."